**Our gateway rewrites outgoing JSON and sometimes adds beta headers. Will that interfere with resuming a turn?**

It can. In Resumable Messages (Claude API beta, header `resumption-2026-10-08`), a resuming request has to stay within what its resumption token allows for fields, beta headers, the user profile and blocks. Even reordered keys can count as a difference, so a gateway that re-serializes JSON deserves a check.

A mismatch returns a 400 `invalid_request_error` with `resumption_request_changed` in `error.details.error_code`. The same code appears when `max_tokens` is too low. In either case, keep the token: correct whatever differs, or raise `max_tokens` if that was the cause, and send the request with the same token.